# How to Take a Zoom Virtual Agent Campaign from Web to Mobile

These steps follow the typical flow of "Virtual Agent Campaign Web and Mobile Wrapper", a use case in the Zoom plugin for Claude (repository anthropics/knowledge-work-plugins). There are six steps, which fall into three pairs.

## Start on the web

**Step 1.** Configure campaign targeting and publish the bot flow.

**Step 2.** Validate web behavior, using campaign controls and event listeners. No mobile work appears in the flow until this check is done.

## Move into the apps

**Step 3.** Embed the campaign URL in Android/iOS WebView containers, which are the parts of a native app that display web content. The URL is the same one that the campaign already uses.

**Step 4.** Inject bridge handlers, which connect the embedded web content to the native app. The flow lists three things for them to cover: exit, common commands and `support_handoff`.

## Govern and release

**Step 5.** Apply URL governance consistently. The three cases named are `_self`, `_blank` and `window.open`.

**Step 6.** Release with shared monitoring for engagement start/end metrics.

## Where to read further

The use case points to four references in the plugin: Virtual Agent Root Skill, Web Lifecycle and Events, Android JS Bridge Patterns and iOS JS Bridge Patterns.